**I've been reading through the mouse actions in the Claude Messages API's `computer` toolset, and it looks to me as if a plain left click can arrive with no position at all. Am I reading that correctly?**

You are. `ComputerLeftClickInput`, the input for the `left_click` action, clicks the left mouse button at the specified (x, y) pixel coordinate when `coordinate` is given. If `coordinate` is omitted, the click lands at the current cursor position instead. Code that carries out these clicks therefore has two cases to handle: a click at an explicit pixel position and a click wherever the cursor already is. The toolset's `double_click` action follows the same rule through `ComputerDoubleClickInput`, using the current cursor position when `coordinate` is left out.